**Quick sanity check before I refactor: is there one shared `FromEnv()` credentials helper that I can pass to both the Bedrock and the Foundry clients in C#?**

Each client has its own helper, with a different class name, in the Anthropic C# SDK's platform packages:

* `AnthropicBedrockClient`, from `Anthropic.Bedrock`, accepts `AnthropicBedrockCredentialsHelper.FromEnv()`. This is the client for Amazon Bedrock's `bedrock-runtime` endpoint (the `InvokeModel` API).
* `AnthropicFoundryClient`, from `Anthropic.Foundry`, is used with `DefaultAnthropicFoundryCredentials.FromEnv()`. This is the client for Microsoft Foundry.

The helper is optional in both cases, since either client also works with explicit credentials. In your refactor, pair each client with the helper listed for it, or supply explicit credentials. The Bedrock package also contains `AnthropicBedrockMantleClient` for the `bedrock-mantle` endpoint, which takes an optional `MantleAwsClientOptions` object.